`/workforce-management/organizational-groups/{organizationalGroupId}` is the path for one organizational group in the Zoom Workforce Management API. Three methods apply to it, according to the Zoom plugin's reference in Anthropic's `knowledge-work-plugins` repository: GET retrieves the group (`getOrganizationalGroup`), PATCH updates it (`updateOrganizationalGroup`) and DELETE deletes it (`deleteOrganizationalGroup`).

```
GET /workforce-management/organizational-groups/{organizationalGroupId}
PATCH /workforce-management/organizational-groups/{organizationalGroupId}
DELETE /workforce-management/organizational-groups/{organizationalGroupId}
```